**Everything fails after about half an hour**

Developers at a fintech startup complain to Callum that short Claude Code tasks finish fine while long ones collapse. Around the 30-minute mark, requests start failing with `401 authentication_error`. His quick smoke tests never catch it.

The startup runs a Claude Code self-hosted environment (public beta on Team and Enterprise plans). Callum's wrapper script, which the runner starts in place of Claude Code, contains this line:

```bash
"$CLAUDE_RUNNER_CLAUDE_BIN" "$@" &
```

The bare `&` severs the child's stdin, which is how the runner delivers fresh tokens. The session appears healthy while the initial OAuth token is valid, roughly 30 minutes. After it expires, every API call that uses the token fails.

The simplest repair is ending the wrapper with `exec "$CLAUDE_RUNNER_CLAUDE_BIN" "$@"`, which preserves stdin. If the child really must run in the background, Callum has to save stdin on descriptor 9 and re-attach it explicitly.